The status bar in the terminal view of `ant beta:sessions connect` (`ant` CLI 1.32.0 or later) reports whether a Claude Managed Agents session is running, idle, or waiting for your approval. The view also lists messages and tool calls live, each call with its duration and outcome. A further layer of detail covers tool inputs and results, token usage, and status events. Ctrl+O shows or hides that layer, and `--verbose` (`-v`) has it visible from launch.

```bash
ant beta:sessions connect sesn_011CZkZAtmR3yMPDzynEDxu7 --verbose
```